The status "can't tell" covers two cases in a measured latency search on a Claude API workload: a change whose quality lands within the noise of the quality bar, and a change whose seconds land within the noise. Neither case means automatic removal. Where the point estimate is favorable, the change stays in play and is tried in a combination, added to the set of kept changes that cost neither quality nor money. The status is recorded with a one-line reason.